**Q: I'm new to this. I've copied all the files from the Zoom plugin's S2S OAuth with Redis example. How do I try it out?**

Testing takes three steps: start Redis, start the app, then call an endpoint. The Server-to-Server OAuth with Redis example in the partner-built Zoom plugin (anthropics/knowledge-work-plugins) gives these commands:

```bash
# Start Redis
docker run -d -p 6379:6379 redis

# Start app
npm start

# Test endpoints
API_BASE_URL="http://YOUR_API_HOST:8080"
curl "$API_BASE_URL/api/users"
```

The first command runs Redis, which caches the Zoom access token, in a Docker container on port 6379. `npm start` launches the Express app. Replace `YOUR_API_HOST` with the host where the app is running. The `curl` call hits `/api/users`, a protected route that lists users through the Zoom API.